**Counting uses versus counting people**

How often a plugin was used and how many people used it are separate questions, and Claude Team and Enterprise organizations get a separate 30-day figure for each. Open a plugin's or skill's page from the **Inventory** tab in **Organization settings** to see both. The count of uses is labeled **Activity (30d)**, and the count of distinct people is labeled **Users (30d)**. One person using a skill several times adds several uses to the first figure but only one person to the second.